A consultant on a long flight with no internet connection is finishing a patch to Anthropic's Terraform provider. She has her tools installed and wonders whether the comparison of the old and new builds will try to contact a live service partway through.

It will not. `tfcompat`, the breaking-change check in anthropics/terraform-provider-anthropic, hosts both providers offline. In its host step, each provider runs behind a relay, and the relay answers the `ConfigureProvider` call itself, so nothing reaches the network. Terraform validates and plans the generated workspaces under each provider, and nothing is applied.

There is a matching limit. `tfcompat` cannot detect changes in anything that calls the API: `Configure`, read, create, update, delete, and import. If her patch alters those operations, a passing run says nothing about them.